Organizations that manage iPhones and iPads with Microsoft Intune gained a way to give employees a managed Claude app on October 5, 2026. The option covers both company devices and personal devices. Anthropic announced it on that date in the Claude changelog, in an entry filed under the Mobile surface, the IT and admins department and the Enterprise account type. The product is named Claude for Intune.